`BetaManagedAgentsMemory` is the object that represents a memory in the Claude API's beta memory stores. A memory is a text document that sits at a path, such as `/projects/foo/notes.md`, inside a memory store. The object's `type` field has the value `"memory"`, and its `memory_store_id` field names the store it belongs to. The Create a Memory endpoint returns this object for the memory it has just made.